A product might use Claude Sonnet 5 for ticket tagging in one place and code review in another, and the two jobs need not run at the same thinking depth. Each workload can have its own level. Where nothing is chosen, Claude Sonnet 5 runs at `high` on the Claude API and in Claude Code. The setting that carries this level, and that steers the model's adaptive thinking, is the `effort` parameter.